Late in a busy week, Leila, a freelance product researcher on a Pro plan, wonders where her Claude allowance went. She had a few ordinary chats, but she also built several dashboards and a narrated short video from her survey numbers, and she had assumed those came from a different pot.

They came from the same one. Claude Data, the feature that turns questions about connected data into dashboards, data stories, short videos, and written summaries, counts toward a plan's usage limits just as the rest of a person's work with Claude does. The feature is offered on Pro, Max, Ultra, Team, and Enterprise plans.

Leila now counts dashboard building alongside her chats when she plans her week. For small fixes she clicks a title, caption, or chart and edits it directly, without asking Claude.